An accounts clerk wants to flag unusually large or small expense claims for a closer look. The statistical-analysis skill in Anthropic's Data Analyst plugin gives three outlier-detection methods. The z-score method, for normally distributed data, flags values more than 3 standard deviations from the mean:

```python
z_scores = (df['value'] - df['value'].mean()) / df['value'].std()
outliers = df[abs(z_scores) > 3]
```

The IQR method uses the interquartile range between the first quartile (Q1) and the third (Q3), and it is robust to non-normal distributions, so it suits skewed claims:

```python
Q1 = df['value'].quantile(0.25)
Q3 = df['value'].quantile(0.75)
IQR = Q3 - Q1
lower_bound = Q1 - 1.5 * IQR
upper_bound = Q3 + 1.5 * IQR
outliers = df[(df['value'] < lower_bound) | (df['value'] > upper_bound)]
```

The percentile method is the simplest, flagging anything below the 0.01 quantile or above the 0.99 quantile:

```python
outliers = df[(df['value'] < df['value'].quantile(0.01)) |
              (df['value'] > df['value'].quantile(0.99))]
```